Legacy ZDR is the one arrangement under which Claude Managed Agents (beta) is eligible for zero data retention (ZDR), and it applies only to self-hosted Managed Agents. Outside that case the feature is not eligible. A Managed Agents session is a stateful resource, which means that its transcript remains stored until you delete it yourself.